**No SSH host in the environment picker**

When the environment picker in Code shows no SSH host, and every attempt to reach a previously saved host is refused, Claude Desktop on third-party (3P) is behaving as it does while SSH remote sessions are off. That is the default until hosts are allowed. The feature runs the Claude Code engine on a remote machine, so turning it on passes the inference credential to each host a user connects to, except for a credential that remains on the device. SSH remote sessions on 3P also depend on Claude Desktop 1.40609.0 or later.